Tomás is prototyping a phone app for a language school and wants to skip building a backend. His plan is to put the secret credential in the app and compute the authorization for each video lesson on the device.

The Zoom plugin in Anthropic's knowledge-work-plugins repository advises against this. Its reference "Forum-Derived Top Questions (Meeting SDK)" calls signatures the most common root cause of Zoom Meeting SDK problems, and its rule is to generate the signature server-side only. The SDK Secret (`sdkSecret`) must never be exposed in browser or mobile client code. For Tomás, that means a server has to hold the secret and produce the signature, and the mobile app must not contain the secret. The same rule would apply if he shipped a web page instead of a mobile app.